**If I get through Claude Academy's AI Fluency course this weekend, will I be fluent by Monday?**

The course itself says otherwise. "AI Fluency: Framework and Foundations" teaches that fluency develops through practice and not through overnight mastery. The practice it means is intentional practice of the four core competencies, called the 4Ds: Delegation, Description, Discernment, and Diligence.

Finishing the course is described as just the beginning. From then on, each interaction with AI is an opportunity to refine your skills and deepen your understanding. For further practice, the course points to more exercises in its Additional activities lesson.